The `/plugin-dev:create-plugin` workflow in Anthropic's plugin-dev plugin assigns skills to specific phases. Phase 2 loads plugin-structure. Phase 5 loads skill-development, agent-development, hook-development, mcp-integration and plugin-settings as needed. The command-development skill is loaded in Phase 5 only for the legacy `commands/` layout. Phase 6 lists no skills to load, since its agents use skills automatically.